An intern at a consulting firm has written code to react when meetings start and end, and now asks where she tells Zoom which notifications to send to her app.

That choice is made in the Zoom Marketplace app, according to the WebSockets event reference in the Zoom plugin, a partner-built Claude plugin in Anthropic's knowledge-work-plugins repository. An event subscription is the list of events the app receives, and the reference sets it up in four steps:

1. Go to **Feature** → **Event Subscriptions**.
2. Select **WebSockets** as the method type.
3. Check the events to receive.
4. Save the subscription.

For her project, she checks the events that her handlers expect, `meeting.started` and `meeting.ended`, and saves. Her handler code decides what happens with each event, while this subscription decides which events reach it.